**Q: Is step-by-step reasoning something only the Opus models get? I mostly use Haiku and Sonnet.**

No. Thinking, the Claude Platform feature in which Claude works through a problem before it writes its answer, is available on every Claude model. Claude Haiku 5.5 (`claude-haiku-5-5`), Claude Sonnet 5.6 (`claude-sonnet-5-6`) and Claude Opus 5.6 (`claude-opus-5-6`) are all supported.

The configuration is the part that varies. Each model has its own default for whether thinking is on, and its own set of accepted values for the `thinking` field in the Messages API. For example, only some models accept `thinking: {"type": "disabled"}`. When you change the model in a request, confirm that the new model accepts the `thinking` value you send.